**Q: Our OpenTelemetry collector gets events from Claude Desktop, but no prompts or replies show up. Is something broken? And if we do turn that on, does Anthropic get the text too?**

Nothing is broken; that is the default. In Claude for Government, the **Telemetry content capture** setting on the Config page decides whether prompt, response, and tool content is included in the OpenTelemetry export, and it begins with no categories selected. Pick the categories you want there, and only those are added. As for Anthropic, the answer is no. Claude Desktop delivers the selected content to your agency's own collector and never sends it to Anthropic.